# How to turn on the Analytics API for a Claude Enterprise organization

The Analytics API lets an organization on a Claude Enterprise plan read its usage and engagement metrics programmatically. These are the same metrics that appear in the analytics dashboard, so the API suits teams that want the numbers in their own dashboards or reporting tools. Claude Cowork data is included alongside Chat and Claude Code data.

**Who does this:** the organization's Primary Owner. No other role can enable the Analytics API or create its keys.

**Steps for the Primary Owner**

1. Open Organization settings > API.
2. Under APIs, turn on Analytics API.
3. Under Keys, click "+Create key".
4. Select the `read:analytics` scope for the new key.

**If the option isn't on the page**

Owners and Admins who open Organization settings > API won't find the Analytics API there at all. The missing entry is the intended behavior and doesn't point to a permissions error on the account. The fix is to ask the Primary Owner for two things: to switch the Analytics API on, and to create a key with the `read:analytics` scope.

Consider a data analyst who wants Cowork, Chat and Claude Code activity in a weekly internal report. She asks an Admin for access, and the Admin finds nothing to click on the API page. The Admin forwards the request to the Primary Owner, who completes the four steps above. With the resulting key, the reporting tool can pull metrics for all three products.